**Deprecation rules in the anthropic-sdk-rust CLAUDE.md**

CLAUDE.md, the contributor guide of Anthropic's anthropic-sdk-rust repository, sets out how names and options are retired. A rename or removal keeps the old name as a deprecated alias, and each deprecation names its replacement. Something that was never released gets no alias and is simply renamed. An option retired ahead of a breaking release (a major version, or a minor one below 1.0) keeps working, is marked deprecated the way the language does it, and is removed at the next breaking release. Passing it fails only if the old behavior can't be honored at all.